Two new associates join the contracts team in a fortnight, and the training coordinator has nothing to give them except a stack of old redlines and an invitation to ask questions.

The firm already has an NDA standards guide, written for its review Project in Claude, and that guide can become onboarding material. The coordinator asks Claude to create a training document based on it for new associates. The request can specify that the document explain the firm's review philosophy, walk through the workflow, and include 3-4 annotated examples showing how common issues are handled. It can also say that the associates should be able to consult it during their first few weeks.

New hires then learn from the same standards that Claude references when it reviews NDAs in the Project.